When all requests to Claude Platform on AWS fail with a federation error in an AWS account that is new to the platform, check for a missing one-time setup step. An integration that worked on Amazon Bedrock never needed this step, so a migration can overlook it. The fix is to enable outbound web identity federation. It is done once per AWS account, so every additional account that hasn't yet used Claude Platform on AWS needs it ahead of its own first call.